Saving only the ID of a Claude Tag attachment is not enough to fetch it later. The attachment record, called a Bundle target, carries no Bundle ID, and requests for it need both IDs, so code has to keep the two together. In the beta Claude Tag API for Claude Enterprise organizations, the Python SDK takes the target ID first and the Bundle's ID as `bundle_id` in `targets.retrieve`:

```python
client = anthropic.Anthropic()

target_id = "btgt_011CZkZpBv9yQd6wKhAr8MnU1CZkZwPd5fSj8tMxUr3ZcH"
bundle_id = "capp_011CZkZjLP1cWxj5EtMmdgbq"

target = client.beta.organization.claude_tag.bundles.targets.retrieve(
    target_id,
    bundle_id=bundle_id,
)
```